**Workshop handout: arrive ready to call Claude Platform on AWS**

Thursday's lab uses Claude Platform on AWS, which serves the Claude API on Anthropic-managed infrastructure through an AWS account. IAM permissions are arranged separately. Please bring the other prerequisites:

1. An active AWS account subscribed to Claude Platform on AWS.
2. The AWS CLI, installed and configured.
3. Outbound web identity federation enabled on the account, a one-time step.
4. Your workspace ID.

**Sign up ahead of time.** Provisioning takes a few minutes, during which the **Sign-up in progress** banner stays still and shows no progress bar. If "Not found" flashes during the sign-in redirect, dismiss it.

**Note your region.** Create a workspace from the AWS Console once account setup is done. Any AWS commercial region is supported, but a workspace is bound to a single one. Look up the ID under **Workspaces** in the Claude Console or on the AWS Console service page.

**Use any of these SDK languages.** Region and API key can be set when the client is created, instead of through `AWS_REGION` and `ANTHROPIC_AWS_API_KEY`. The key applies only to API key authentication.

| Language | Region | API key |
| --- | --- | --- |
| Python | `aws_region` | `api_key` |
| TypeScript, PHP | `awsRegion` | `apiKey` |
| Go | `AWSRegion` | `APIKey` |
| Java | `.region()` | `.apiKey()` |
| C# | `AwsClientOptions.AwsRegion` | `AwsClientOptions.ApiKey` |
| Rust | `.region()` | `Auth::ApiKey` |

**During the lab.** The Claude Console Usage page can need a few minutes to show data after your first call.